**Scope of the prefill removal**

Prefill, meaning a partial assistant message that Claude continues from, was removed within narrow limits. The change covers the last assistant turn only, and it applies to Claude 4.6 and later models and Claude Mythos Preview. Models that came before Claude 4.6 still support prefills. Assistant messages added at other points in the conversation are unaffected. Most of the jobs prefill used to do no longer need it, because model intelligence and instruction following have advanced.